**Q: I figured every platform has the same options. Can I set web domain restrictions through Managed Agents on Microsoft Foundry?**

The platforms differ. On Microsoft Foundry, web domain restrictions for Claude are Available through the Messages API, for all models. Managed Agents is not listed as a supported API for this feature there. Claude Models on Google Cloud (Google managed) has the same support: Messages API Available for all models, with Managed Agents not listed.

On either platform, set `allowed_domains` or `blocked_domains` on the `web_search` or `web_fetch` tool in your Messages API request. Watch the Google Cloud naming, because the other offering, Claude Models on Google Cloud (Anthropic managed), does list Managed Agents in Beta, as do the Claude API and Claude Platform on AWS.